**I moved to my Claude Team as an Apple subscriber, but my personal account still opens. Can I keep using it for my own stuff?**

Only briefly, and with caveats. For people who subscribed to Pro, Max, or Ultra through the Apple App Store, the personal Claude account closes a few weeks after the move to a Team or Enterprise organization. It's then deleted per Anthropic's data retention practices.

Chats you start in the personal account during those weeks usually move to your organization as well, and the organization can access them. Credits you buy after the move aren't refunded.